# How to Ask Claude About Microsoft Technologies with Microsoft Docs

This guide assumes that the Microsoft Docs plugin from the Claude plugin marketplace is installed. The plugin links Claude to learn.microsoft.com, the site that holds Microsoft's official documentation, so questions about Azure, .NET, Windows, Microsoft 365, Power Platform and more can draw on official docs, API references and code samples.

**Step 1: State the topic.** Ask Claude to look up any Microsoft technology topic. According to the plugin's marketplace listing, Claude then searches the official docs automatically.

**Step 2: Phrase the request around what you need.** The listing suggests four prompts to try, and each one shows a different kind of request:

- To understand a concept, ask "How does Cosmos DB partitioning work?"
- To locate a getting-started guide, ask "Find the quickstart guide for Azure Functions in Python".
- To see code in a chosen language, ask "Show me code samples for the Azure Blob Storage SDK in C#".
- To check an API, ask "Verify that the method HttpClient.GetStringAsync exists in .NET 8".

**Step 3: Request the whole page when you need it.** Some tasks call for a complete tutorial or a detailed API reference. In those cases you can ask Claude to fetch the full documentation page. A developer who has found the Azure Functions quickstart for Python, for example, could follow up by asking Claude to fetch that page in full before working through it.